Company policy tells Wei, a platform engineer, that unattended automation should use a token issued to the organization and not to a person. He plans to put one in the vault for the Sentry autofix quickstart from anthropics/claude-quickstarts.

That plan doesn't work over MCP. An org auth token or an internal integration token isn't tied to a user's session, and Sentry's hosted MCP server accepts those only as:

```
Authorization: Sentry-Bearer <token>
```

The scheme is a fixed property of `mcp.sentry.dev`, not something an organization configures, and the Anthropic vault can't send it, since it presents MCP credentials only as `Bearer`. The Sentry triage quickstart has the same limitation and records the test that showed it. The Sentry plugin in Claude Code is unaffected, because Claude Code holds that OAuth session itself.